A car rental company is writing its own reader for Claude API streams and wants a short rule set for rebuilding the arguments of its reservation tool. The whiteboard draft has a dozen branches.

Three events are enough, and each has one action:

1. `content_block_start` with `type: "tool_use"`: begin with `input_json = ""`. The `input: {}` in this event is only a placeholder.
2. `content_block_delta` with `type: "input_json_delta"`: run `input_json += event.delta.partial_json`.
3. `content_block_stop`: parse the accumulated string, with a guard around the parse.

This accumulation contract covers standard tool-use streaming and fine-grained tool streaming (`eager_input_streaming` set to `true`) alike. The guard in step 3 is needed because fine-grained fragments are not validated by the server, and a response can also stop at `max_tokens` in the middle of a parameter.